An approach paragraph is the short prose part of a plan for eval hill-climbing, the practice of improving a Claude-powered app against a fixed eval over several rounds. It states how the loop will run. One example describes the cycle of a round: a fresh analyzer reads the train traces (transcripts of the training cases) and proposes one change, the change is applied, the full set is rerun and a status table is posted. The example also says which changes merit a round, names the levers to try early, and ends with "Running 8 rounds max."